Both `report.html` and `narrative.md` serve as the home for detail in an eval hill-climbing run, the `/claude-api hillclimb` loop that improves a Claude-powered app against a fixed eval. With the detail kept in these two files, the chat needs only one concise update per round. That update focuses on outcomes: what was run, the score, what will be tried next, and a path or link to open.